**Something odd is happening with my Claude API calls from Python, and I can't see what the `anthropic` package is doing. Is there a verbose mode, and do I need a special logging library for it?**

There is, and an environment variable turns it on. Set `ANTHROPIC_LOG=debug` in the environment your program runs in, and the Anthropic Python SDK begins logging. `ANTHROPIC_LOG=info` is the other accepted setting. No extra library is involved, because the SDK emits its logs through Python's standard `logging` module, the one included with the language.